**Page references: use the viewer's numbering**

Logical page numbers, meaning the ones a PDF viewer displays, are the numbers to use when a prompt to Claude mentions particular pages. This is one of the best practices for PDF support in the Claude API. To ask about a table, open the file in a viewer, note the page number shown there, and write that number into the prompt, for example "Explain the table on page 14."